# Decision Guide: What to Do After Drafting a Prompt for Claude

With a first draft of a Claude prompt in hand, a developer typically chooses among three paths. They differ in how much testing takes place and in how much risk is carried into production.

| Path | What happens | Tradeoff |
|---|---|---|
| 1. Single test | The prompt is run once and judged good enough. | There is a significant risk of breakage in production when users send unexpected inputs. |
| 2. A few tests and tweaks | The prompt is run a few times and adjusted for a corner case or two. | This is better than path 1, but the application stays vulnerable to user behavior nobody considered. |
| 3. Evaluation pipeline | The prompt is scored, then revised on the basis of objective data. | More work and cost come upfront, in exchange for much more confidence in reliability. |

An evaluation pipeline here means automated testing that gives a prompt a score.

**Has the prompt been run only once?** One good result says little about the inputs that real users will supply. Shipping at this stage accepts a significant chance of failure in production.

**Has it been patched for one or two odd cases?** That is an improvement, yet the patches cover only the cases that occurred to the developer. Users often do things that fall well outside them.

**Does the application need a prompt that can be relied on?** Choose path 3 and plan for the extra effort and expense at the start. Score the draft, revise it according to the data, and score it again.